A cycling-race organizer stores timing exports in Google Cloud Storage and wants Claude to read them. Its developer prefers a short Python script to hand-built HTTP calls, and `service-account-key.json` is already on disk.

The Python SDK adds the key as a credential in a Claude Tag Bundle through the Claude Tag API, which is in beta and for Claude Enterprise organizations only:

```python
from pathlib import Path
import anthropic

client = anthropic.Anthropic()

credential = client.beta.organization.claude_tag.bundles.credentials.create(
    "capp_011CZkZjLP1cWxj5EtMmdgbq",
    display_name="Cloud Storage reports",
    allowed_hosts=["storage.googleapis.com"],
    auth={
        "type": "gcp_service_account_key",
        "key": Path("service-account-key.json").read_text(),
        "scope": "https://www.googleapis.com/auth/devstorage.read_only",
    },
)

print(credential.id)
```

The Bundle ID comes first, as a positional argument, and the organizer substitutes its own. `allowed_hosts` names the Google API host that Claude calls, and `key` receives the file's text. The request needs an Enterprise Admin API key. The printed `credential.id` starts with `apc_`.